An engineer asks a bridge-design assistant for a load simulation and the price of steel. Claude calls `run_simulation`, which takes eight minutes, and `get_material_price`, which is instant. Today the app holds both answers until the simulation ends.

Async tools on the Claude Messages API remove that delay. To make the simulation call async, the application sends a running result as the call's first result: a `tool_result` block with `status: "running"` and short `content` saying that the work is still going, with a job ID. The price lookup gets its ordinary result in that same message, since a response's other calls are answered together as usual. The simulation's output follows later in another `tool_result` block for the same call.

The tool's definition stays unchanged, but it must be a custom tool that the request defines. `tools` also needs the wait tool (`wait_20261101`), and the model must be Claude Opus 4.8 or newer.